**Q: I've enabled `compaction_control` on my Python tool runner. How can I log when a compaction happens and see what the summary says?**

Compare the message count between turns. Compaction clears the history and resumes from a summary, so a drop in the count marks it. The Claude Cookbook tutorial of November 24, 2025 used this approach with a `runner` from `client.beta.messages.tool_runner` in the Anthropic Python SDK (0.74.1 or later):

```python
prev_msg_count = 0
for message in runner:
    messages_list = list(runner._params["messages"])
    curr_msg_count = len(messages_list)
    if curr_msg_count < prev_msg_count:
        print(messages_list[-1]["content"][-1].text)
    prev_msg_count = curr_msg_count
```

The length of `list(runner._params["messages"])` gives the current count, and `messages_list[-1]["content"][-1].text` holds the summary text right after a compaction.